Helm is one of two deployment paths for the tunnel stack, the software that runs inside your network and dials in with an MCP tunnel's token. Anthropic supplies a Helm chart that installs the stack on a Kubernetes cluster, while Docker Compose runs it on a single host. MCP tunnels route traffic to MCP servers in a private network. On Claude Platform they are in research preview, and trying them requires requesting access at https://claude.com/form/mcp-tunnels.